Barrier, binary and Asian options can be valued in the LSEG Financial Analytics Plugin as well as vanilla ones. A valuation gives the premium together with risk metrics and all five Greeks (delta, gamma, vega, theta, rho). To see which templates can be priced, a user calls `option_template_list`. The valuation itself is done by the other tool in the `~~options` category of the LFA MCP Server, `option_value`.